Thorough implementation details in the body of an Agent Skill's `SKILL.md` explain how to do a task, but selection is driven by a different part of the file. To pick the right Skill from potentially 100+ that are available, Claude relies on a single field in the YAML frontmatter, and an author has to put enough detail there for Claude to judge when the Skill applies. That field is `description`, and a Skill has just one.